"Compare within one run" is a ground rule of the claude-api skill's `/claude-api latency-optimize` workflow. To evaluate a latency change in a Claude API application, the current setup is timed beside the changed one, using the same tasks and the same client. A number recorded earlier is never used as the baseline. The reason is that latency varies with traffic load and with time of day, so an old figure may reflect different conditions.